When choosing where a new Claude Code background session should run, agent view can offer you any directory that already hosts a listed session, Git repositories sitting one level under the folder you launched from, and registered worktrees inside the launch repository's own tree. Those worktrees, including ones Claude made in `.claude/worktrees/`, show the branch they have checked out. Folders with a space in their name are left out. You bring up these suggestions by entering `@` in the dispatch input of `claude agents`, which is in research preview.